`TranscriptsExpiryDays` feeds the lifecycle rules for both `transcripts/` and `review-summaries/` in an Enterprise Frontier Safeguards (EFS) S3 bucket. Its default is "28", its range is whole numbers from 1 to 28, and the default should stay unless Anthropic gives another number. Summaries follow `ReviewExpiryDays`, the review-file period, whenever that is shorter. On expiry a file turns into a noncurrent version, which expires 3 days later. Removal can lag because S3 rounds each step up to the next midnight UTC and removes files in the background.